**Joining by PIN in the Multi-Step Form Assistance workflow**

Multi-Step Form Assistance is the workflow example in the Form Completion Assistant use case of the partner-built Zoom plugin, kept in Anthropic's knowledge-work-plugins repository. It shows a Zoom Cobrowse session being joined by PIN. A customer who opens a four-step loan application gets confused at step 2, clicks "Need Help?" and receives a PIN (123456 in the example). The customer then calls support, and the agent opens a case and enters that PIN to join the session.